**`options.env` in the Claude Agent SDK for TypeScript**

`options.env` sets the environment of the CLI subprocess that the SDK spawns, and its behavior changed twice in close succession. Version 0.2.111 made it overlay the inherited `process.env`. Version 0.2.113 undid that in a breaking change, so `options.env` once again replaced `process.env`. Under the 0.2.113 behavior, adding or overriding individual variables requires spreading the parent environment first:

```ts
env: { ...process.env, MY_VAR: "x" }
```